InfoTrack is a plugin listed in the Claude marketplace, at claude.com/marketplace/plugins/infotrack. Its listing sums up its subject in one line: "Australian legal, property and compliance searches". A user adds the plugin by following the link labelled "Add to Claude" on that listing page, and the link opens in a new tab.